**Lab: get one JSON field back from the Claude Messages API**

**Goal.** Turn a sentence such as "We landed in Lisbon at noon" into an object with a single `city` string.

**Step 1: choose the feature.** The API has two separate features for schema conformance. Structured outputs gets a response that follows a JSON schema. Strict tool use, enabled with `"strict": true` in a tool definition, makes every completed tool call match that tool's `input_schema`, the schema of its parameters. This lab wants the reply itself as JSON and runs no tool, so structured outputs is the fit.

**Step 2: add the schema.** Put it in `output_config.format`, an object that has `"type": "json_schema"` and a `schema` field. Add this to the request body:

```json
{
  "output_config": {
    "format": {
      "type": "json_schema",
      "schema": {
        "type": "object",
        "properties": { "city": { "type": "string" } },
        "required": ["city"],
        "additionalProperties": false
      }
    }
  }
}
```

**Step 3: read the result.** The response field `stop_reason` says why generation ended. For `end_turn`, the JSON is in the last `text` block of `content`. Any other value means that the JSON can be absent or incomplete. In the Python function below, `response` is a message returned by `client.messages.create` in the Anthropic Python SDK:

```python
import json

def read_city(response):
    if response.stop_reason != "end_turn":
        raise RuntimeError(f"JSON not reliable: {response.stop_reason}")
    texts = [b.text for b in response.content if b.type == "text"]
    return json.loads(texts[-1])["city"]
```

**Check your understanding.** Why does the function index `texts[-1]` instead of `texts[0]`? The JSON belongs to the final `text` block. Why is the stop reason tested before parsing? The schema setting alone doesn't promise complete JSON for a response that ended another way.